When a developer moves a workload from the first-party Claude API to Google Cloud, one question is whether long prompts will still fit. If the destination is Claude Models on Google Cloud (Anthropic managed), the offering that Anthropic operates and Google Cloud bills, the context window doesn't change. Each model keeps the per-model limit that it has on the Claude API.